A few thousand tokens read per call is not enough to justify giving a subagent its own context, while tens of thousands from logs, long documents or big search results roughly is. Even a large figure is not final, because a tool that filters, searches or paginates might return less. Where that is possible, turning the subagent into part of the main agent (the `fold` verdict) with an improved tool is often the better plan, and the owner is asked about it as an open question. This guidance is the context test of the audit in Anthropic's single-agent-loop-kit.